**Switching models in the middle of a turn from the SDK**

*I drive Claude Code headlessly through the SDK. If I send `set_model` while Claude is partway through a long turn, does it wait until the turn finishes?*

It used to wait, but that changed. Claude Code 2.1.212, released July 17, 2026, made headless and SDK sessions apply a `set_model` control request mid-turn. The next model round-trip uses the new model, instead of the switch being held until the next turn. So a long turn made up of several round-trips can start on one model and continue on another. If your code sends `set_model` early on the assumption that it only affects the following turn, move the request to after the current turn ends.